**Flagged-message footer line and "Always deliver" in Claude Code 2.1.332**

The flagged-message footer line is an interface element added in Claude Code 2.1.332. It stays on screen while a flagged message has the session on a different model, and it remains until the user picks a model with `/model`. The same release added a second item, an "Always deliver" choice in the prompt that appears for held messages from other sessions.